# Rollout checklist: bringing Enterprise Grid channels into Claude Tag

An administrator who sets up many Slack channels through the Claude Tag API can prevent most failures by checking Slack first. The API is a beta that only Claude Enterprise organizations can use, and the operation involved is Set Up Slack Channel.

## Before each setup request

The request verifies these conditions first and returns `404` when one isn't met:

- [ ] The channel belongs to the workspace.
- [ ] The channel has not been archived.
- [ ] Claude's Slack app can see the channel.
- [ ] The app is installed in the workspace. When your organization owns the workspace through an Enterprise Grid, the installation must be on the Grid.

## If `404` persists with no error code

- [ ] List your workspaces, unfiltered, with the same key and headers.
- [ ] On `200`, recheck every ID in the path, body and query. One wasn't found or isn't your organization's, or it refers to a Grid workspace that isn't set up yet.
- [ ] On `404`, send `anthropic-beta: experimental-claude-tag-2026-10-21` and verify that the API is enabled for your organization.
- [ ] On any other status, fix that error first.

## During a large batch

- [ ] Honor `429`. Either the organization exceeded a Claude Tag API rate limit, or Slack throttled the channel lookup that a setup request makes. Pause for the seconds given in `retry-after`, then resend.
- [ ] Treat a `409` with `slack_channel_set_up_settings_conflict` as a sign that the request might have set the channel up.
- [ ] After a `409` on a reply mode change for a channel shared across Grid workspaces, read the channel, because the new mode might be in effect.

Outside those two cases, a `409` means that none of the requested changes were made.